**How to Bring a Managed Agents Webhook Endpoint Online**

With Claude Managed Agents webhooks, Anthropic POSTs an HMAC-signed notification to your HTTPS endpoint when a resource such as a session or vault changes state. Endpoints are registered only in the Console, under Manage -> Webhooks; there is no programmatic endpoint-management API yet. Four checks belong before the first real session.

1. **Register the final URL.** Delivery never follows redirects. If the URL answers with any `3xx`, the endpoint is disabled on that first attempt with the reason `auto-disabled: endpoint URL returned a redirect (3xx)`. Confirm that a POST to the exact URL is handled there and is not forwarded to another path or host.

2. **Check what the hostname resolves to.** The URL must be HTTPS on port 443 with a publicly resolvable hostname. When it resolves to a non-public IP at connect time, the endpoint is disabled immediately and the reason reads `auto-disabled: endpoint URL resolved to an invalid address`.

3. **Use webhook event names.** The values of `data.type` form their own namespace, apart from the event types on the server-sent events (SSE) stream. The webhook names are `session.status_idled` and `session.outcome_evaluation_ended`. The similar-looking `session.status_idle` and `span.outcome_evaluation_end` are SSE types, and those constants should not be reused in a webhook handler.

4. **Subscribe first, then start the work.** An event goes only to endpoints subscribed to its type at the moment of emission. If you launch sessions in the morning and add `session.status_terminated` in the afternoon, terminations emitted in between while nothing was subscribed are never delivered, because a later subscription does not backfill.

Store the `whsec_` signing secret during registration as well, since it is shown once, at creation.